**The registry and secrets manager check that Claude Code dropped**

Finding out whether a repository relied on a secrets manager or a private package registry was once part of Claude Code's usage data collection. Version 2.1.359 (January 5, 2027) removed the file reads behind it. The files that Claude Code stopped opening for usage data included `.envrc` and `.npmrc`.